Before approving anything new, Hannelore, who manages the budget for an immunology department, asks one question: what will it add to the invoice? Her scientists already have BioRender accounts and use Claude, and they want Claude to find figure templates and their saved figures for them. She has drafted a purchase request with a blank line for an add-on licence and another for onboarding charges.

Neither line needs an amount. The BioRender integration for Claude, a connector that searches BioRender's template library and users' files and drafts figures, requires no additional licensing or setup fees. It is open to all BioRender users with an active account, who log in with their BioRender credentials. The item she should still track is drafting. Searching is free on all BioRender plans, but each drafted figure counts toward the user's BioRender AI usage.